Before recommending a marketplace add-on to the staff of her nonprofit, an IT coordinator named Dana likes to know exactly what comes inside it. She is looking at Plugin Management, a plugin in the Claude marketplace for creating, customizing and managing plugins that fit an organization's tools and workflows, and she asks what it actually contains.

Under "What's included," the listing names two skills, each aimed at a particular kind of request. The first, `cowork-plugin-customizer`, customizes a Claude Code plugin for a specific organization's tools and workflows. The second, `create-cowork-plugin`, guides users through creating a new plugin from scratch in a cowork session. Dana can therefore tell her colleagues that Plugin Management has one skill for tailoring a plugin they already have and another for building a new one.